A new teammate in a Claude Console organization can begin with the Console and the playground and no API keys, then move up once their work calls for more. The organization role that gives this starting level of access is `user`, the recommended choice for fresh invites. After the person accepts, an admin can promote them through the Admin API, for example to `developer` with the Anthropic Python SDK 1.1.0 or later:

```python
email = "new.teammate@example.com"
teammate = next(iter(client.beta.organization.users.list(email=email)), None)
if teammate:
    client.beta.organization.users.update(teammate.id, role="developer")
```